**I opened the Claude for Desktop log folder and there are several files. Which one tells me about connection problems with my MCP server?**

Read `mcp.log`. In Claude for Desktop, that file holds general logging about Model Context Protocol (MCP) connections, and connection failures are recorded there too. It sits in `~/Library/Logs/Claude` on macOS and in `~/.config/Claude/logs/` on Linux.

The files beside it with names like `mcp-server-SERVERNAME.log` serve a different purpose: each one contains the stderr output from the server it is named for. So use `mcp.log` for questions about whether Claude for Desktop managed to connect, and use the per-server file for what the server itself wrote to stderr.